**Hi all! I'm building a small reporting app that should hand back a slide deck one day and a spreadsheet or Word file the next. How do I tell the Claude API which ready-made Skill I mean?**

Reference it by `skill_id`. The pre-built Agent Skills, which Anthropic provides for common document tasks, use four values on the Claude API:

| Document type | `skill_id` |
| --- | --- |
| PowerPoint | `pptx` |
| Excel | `xlsx` |
| Word | `docx` |
| PDF | `pdf` |

For your app, that means `pptx` for the deck, `xlsx` for the spreadsheet and `docx` for the Word file. List each Skill's `type` and `skill_id` in `container.skills`, and include the code execution tool, because Skills run in that tool's container.